A public MCP (Model Context Protocol) client that uses the authorization code grant and receives callbacks on local port 3000 can describe itself with this JSON, hosted at the URL given in its own `client_id`:

```json
{
  "client_id": "https://app.example.com/oauth/client-metadata.json",
  "client_name": "Example MCP Client",
  "client_uri": "https://app.example.com",
  "logo_uri": "https://app.example.com/logo.png",
  "redirect_uris": [
    "http://127.0.0.1:3000/callback",
    "http://localhost:3000/callback"
  ],
  "grant_types": ["authorization_code"],
  "response_types": ["code"],
  "token_endpoint_auth_method": "none"
}
```

Both the `127.0.0.1` and `localhost` callbacks are listed, and "none" marks the client as public. This is the sample Client ID Metadata Document from SEP-991, created 2025-07-07 and preserved as a historical record.